# Troubleshooting interactive PDF forms made with Claude

These entries cover fillable PDF forms that Claude builds in chat, with fields that recipients type into, select from or check.

**I can't tell from the chat preview whether the fields work.**
The preview shows what the form looks like. To test its interactivity you need to download the actual PDF. In the downloaded file, click the fields, try each dropdown and check the tab order before anyone else receives the form.

**The form doesn't look like the rest of my materials.**
Check whether you uploaded brand materials and style preferences, which are the required context for this task. Files such as a branding guidelines PDF or an event flyer PDF give Claude something to match in color, text or layout, so that the form feels cohesive with your other documents.

**The layout is right, but my logo and colors are missing.**
Continue the same conversation and specify the design or formatting change you want. A follow-up prompt can protect the parts you like:

> I've uploaded our company logo and brand colors—can you update the PDF to include both? Keep the current layout but match our style guide.

**I want a higher-quality file.**
Give Claude more time to think the output through. You can raise the effort level in the model menu, or turn on thinking. The second route is available only if your selected model has a thinking toggle. Both steps are optional.